**Delete Code Artifact: what a 200 response means**

Delete Code Artifact, the endpoint of Anthropic's Compliance API that permanently and irreversibly deletes a Code Artifact and all its versions, returns a 200 response to signal two things: the deletion is initiated, and the Artifact is claimed. Content removal completes asynchronously, so the 200 status alone does not confirm that removal has finished.

```
DELETE /v1/compliance/apps/code/artifacts/{artifact_id}
```